# Questions from a Rust developer new to MCP servers

**Is there an SDK for building Model Context Protocol (MCP) servers in Rust?**
Yes. It is the `rmcp` crate, whose features cover server implementation, procedural macros and the stdio transport.

**What should I know before following the Rust weather server tutorial?**
The Rust path of "Build an MCP server" (revision 2026-07-28) takes three things for granted: you can program in Rust, you are comfortable with async/await in Rust, and you are familiar with LLMs like Claude.

**How do I get the toolchain on Windows?**
Fetch `rustup-init.exe` from https://rustup.rs/ and run it.

**What about macOS or Linux?**
One command performs the installation:

```bash
curl --proto '=https' --tlsv1.2 -sSf https://sh.rustup.rs | sh
```

**How can I tell that the installation worked?**
Ask both tools for their versions with `rustc --version` and `cargo --version`.

**I usually debug by printing. Can I keep doing that?**
On a STDIO-based server, which communicates through standard input and output, you can print only if the text stays off stdout. Write `eprintln!("Processing request");` where you would have written `println!("Processing request");`. The `eprintln!` macro targets stderr, whereas `println!` targets stdout and would corrupt the JSON-RPC messages.

**Does the same restriction hold for every MCP server?**
No. An HTTP-based server may log to standard output, since that output does not interfere with its HTTP responses.